Two brothers each run a store: Andre's pet supply shop is on Shopify, while Luc's garden tool shop is on a platform that is neither Shopify nor Wix. Luc wonders whether sending a spreadsheet gets him a thinner cleanup than the one Andre received.

He gets the same method. The catalog refresh in the seo-ai-visibility skill, from Anthropic's small-business plugin, treats its CSV path like the connected Shopify and Wix path in three respects. The scoring is the same: title, description, image alt text, and SEO title and description each pass or fail with a reason. The revenue ordering is the same: products are sorted by units sold or revenue over the last 90 days. The batching in the review is also the same, in groups of 20 to 25.

One thing differs, and the skill states it exactly: "The only difference is the owner clicks import."